Kenji inherited a Claude Enterprise setup that a former colleague assembled in a hurry, and he has decided to rebuild it properly. Rollout training sounds to him like something for people starting from zero, so he nearly skips it.

The Claude Academy course "Deploying Claude Enterprise with Confidence" is meant for him too. Its audience is people who lead or assist with their company's Claude Enterprise rollout and who will be the ones keeping it running. The stage can be before provisioning, mid-pilot, or rebuilding. Kenji is rebuilding and will maintain the result, so he matches the description. He can use the course to go through the five decisions (Structure & Identity, Access, Governance, Spend, and Visibility) for his existing organization and record them in a rollout plan.